Claude Opus 4.8 and newer models were the ones Anthropic listed on December 9, 2026 as able to keep working on a task while a tool call, such as a build or test run, is still finishing. The capability those models gained that day is called async tools.